**Two jobs at a game studio, two models**

A game studio wants Claude for two very different tasks. One is an agent that keeps working through a sprawling physics engine, refactoring and rerunning tests over a long stretch. The other is a small helper that writes a unit test for one named function.

Anthropic launched a model for each kind of work on December 21, 2026. Claude Opus 5.6 (`claude-opus-5-6`) was built for long-running agentic coding and knowledge work, which describes the engine refactor. Claude Sonnet 5.6 (`claude-sonnet-5-6`) was built for well-scoped coding, agent, and enterprise workloads, which describes the test writer. The studio can send each task to its own model ID.

One condition comes with the first choice: Claude Opus 5.6 requires 30-day data retention unless the organization is eligible to use it with zero data retention (ZDR).